A quiet Compliance API Activity Feed is no sign that Claude prompts and responses went unprocessed. Serving the model, running safety classifiers and running abuse-detection pipelines are part of normal operation, and none of them writes the `anthropic_access` event that marks a human view by Anthropic staff. One automated action does leave a trace: when automated processing initiates preservation, Access Transparency records it as a `cmek_preserve` event.